**Q: We open a fresh Slack channel for each outage. What do we have to do so that Claude knows our oncall context there?**

Normally nothing, if the workspace uses the claude-tag-oncall plugin. Its `incident-init` skill is automatic: it runs by itself on Claude's first contact with an incident or alerts channel. First contact can mean that Claude was invited, that it got its first @-mention, or that the channel was just created. The skill loads the existing oncall memory there, meaning the shared notes that teams write by running `oncall-init` in their monitoring channels. To trigger it yourself, say "@Claude load the oncall setup here".